**Lookup table: where to find each detail of a dynamic workflow run**

Claude Managed Agents (beta) lets an agent write a dynamic workflow and start a run of it for work with many pieces. A run has named phases and does its work in threads, each of which is a context-isolated event stream inside the session. This table maps a developer's question to the place that answers it.

| Question | Where to look | Paid turn? |
|---|---|---|
| What are the run and its phases called, and how are they described? | `workflow_run.created` | No |
| What was a given thread told first? | `agent.thread_message_received` on that thread's own stream | No |
| What system prompt did the workflow give an agent that it defined? | `system` on the thread's `agent` | No |
| What does the workflow itself say? | Ask the agent that wrote it | Yes |

Taken together, the first three rows show how the workflow carved up the job. Phase names and descriptions give the outline, and the opening inputs show which piece went to which thread. It is therefore wrong to conclude that events can't explain the division of work.

Two details in the table are easy to miss. A thread's first input appears on that thread's own stream, so that is the stream to read. The `system` row applies to agents that the workflow defined itself.

The last row differs in kind. No Claude API endpoint returns the workflow text, and no stream carries it. The only route is a message to the agent in the same session, and that message costs a paid turn. Someone working on another person's session should say so and have their approval before sending it.